**Claude Mythos 5 supports thinking titles, so it must get them on Bedrock's `bedrock-runtime` endpoint too, right?**

Don't assume that. Claude Mythos 5 and Claude Mythos Preview are supported models for thinking titles, but neither appears on the model list for Amazon Bedrock's `bedrock-runtime` endpoint.

From the Fable and Mythos families, that endpoint offers titles in beta on the Messages API for five models:

- Claude Fable 5.2
- Claude Fable 5.1
- Claude Fable 5
- Claude Mythos 5.2
- Claude Mythos 5.1

Titles are brief status lines that stream while Claude thinks. With any of those five, stream the request, set `thinking.display` to `"titles"`, and include the `thinking-display-titles-2026-12-01` beta header.